Switching a system off with the configuration flags of Claude for commerce makes its tools and prompt lines drop out of the agent. The flags are meant for businesses that adapt this open-source blueprint for shopping and merchant agents by hand and do not have every system it covers. Scope can shrink further for a pilot, which can implement search and product details and stub the rest.